**Q: Refactoring a hand-rolled Claude agent so that a turn can contain any number of tool requests. What should the loop body look like?**

Gather results in a list that resets on each pass, then append two messages and call the Messages API again. This Anthropic Python SDK example uses `claude-opus-5-6`. It assumes `client`, `tools` and `messages` exist, `response` is the first reply, and `run_tool` is your dispatcher from tool name to code.

```python
while response.stop_reason == "tool_use":
    tool_results = []
    for block in response.content:
        if block.type == "tool_use":
            tool_results.append({
                "type": "tool_result",
                "tool_use_id": block.id,
                "content": json.dumps(run_tool(block.name, block.input)),
            })

    messages.append({"role": "assistant", "content": response.content})
    messages.append({"role": "user", "content": tool_results})

    response = client.messages.create(
        model="claude-opus-5-6",
        max_tokens=1024,
        tools=tools,
        messages=messages,
    )
```

Every `tool_use` block gets a matching `tool_result`, and all the results travel in one user message.